To have `claude-opus-5-6` curate an agent's memory from Python, gather the ID of an existing memory store and the IDs of the sessions to learn from. Steering text is optional and goes in `instructions`. These values are passed to `client.beta.dreams.create`, which starts a dream in Claude Managed Agents, a research preview on the Claude API, and returns an object whose `id` has the prefix `drm_`.

```python
dream = client.beta.dreams.create(
    model="claude-opus-5-6",
    inputs=[
        {"type": "memory_store", "memory_store_id": store_id},
        {"type": "sessions", "session_ids": [session_a, session_b]},
    ],
    instructions="Focus on coding-style preferences; ignore one-off debugging notes.",
)
```